An agent that looks up an order, reads the result and then decides whether to call a second tool benefits from reasoning in the gap between those calls. The Claude API provides this automatically to requests with `thinking: {"type": "adaptive"}`, the mode in which the model determines when and how much to think. Requests with a manual `budget_tokens` budget need a beta header, `interleaved-thinking-2025-05-14`, which works on Claude Haiku 4.5, Claude Sonnet 4.5, Claude Opus 4.5 and, in deprecated form, Claude Sonnet 4.6. The feature's name is interleaved thinking.